**Why training on unlabeled text is not enough**

Skill at answering questions and following instructions does not come automatically from initial training on unlabeled text, which is how pretrained large language models (LLMs) start out. Further training and fine-tuning, including reinforcement learning from human feedback (RLHF), raise capability on various tasks. That extra stage is what separates Claude from a basic pretrained LLM, as an evaluation answer in the Claude Cookbook's retrieval augmented generation (RAG) guide of July 2, 2024 explained.